A compliance officer deciding whether to close or escalate a surveillance alert can work from a written recommendation that already explains its reasoning. Claude produces that write-up after reading the flagged trade or message and rating the likelihood that it is a genuine problem, while the final call stays with the officer. Anthropic describes this arrangement in its guide "The AI investment firm".